Two early questions face an organization bringing Claude into its software development lifecycle (SDLC): what differs from the traditional process, and where to begin. The first is answered by comparing traditional and AI-native practice at each of six stages. The second is answered by picking a first play from a dependency graph. Both skills are taught in Claude Academy's "The AI-native SDLC playbook".